A skill from a Claude Code plugin is run with a prefix, such as `/svg-splitter-review:<skill-name>`, following the pattern `/plugin-name:skill-name`. The prefix prevents collisions with other people's skills, and it comes from the `name` field of the plugin manifest (`.claude-plugin/plugin.json`). The manifest itself is optional, and `name` is its sole mandatory field. For updates and version tracking to function for a whole team, the author also versions the plugin the way any dependency is versioned, for example `"version": "0.1.0"`.